A city budget analyst has firm habits. His memos open with the recommendation, and his financial models follow a layout he has refined over years. What bothers him about AI help is the prospect of explaining these habits again every time he starts a new piece of work.

Claude for Google Workspace lets users set preferences for this purpose. The product is an add-on, in beta, for using Claude in Google Docs, Sheets and Slides. The analyst tells Claude how he builds a model or how he drafts a memo, and Claude works that way the next time. Anthropic uses those same two tasks as its examples: "Tell Claude how you build a model or draft a memo. It works that way next time." For him, that means describing the memo order and the model layout to Claude.